`ask-caisey.md`, in the Claude for Financial Advisors plugin, fixes the wording for asking CAISey, CAIS's assistant, who holds a fund: "Which of my clients hold a position in {fund}?" The placeholder `{fund}` stands for the fund's name. Claude is told to ask about "my clients" and never about "families", a word the file says CAISey has taken as a question about the fund alone.